**The dungeon master falls silent mid-battle**

Players in a chat server run a tabletop campaign narrated by an agent on Claude Managed Agents. During a fight the narration stops, and every line the players type produces an error in the bot's log. The session's `stop_reason` is `budget_reached`, and the bot relays each line with the Python SDK:

```python
client.beta.sessions.events.send(
    session.id,
    events=[{"type": "user.message",
             "content": [{"type": "text", "text": "I attack the troll."}]}],
)
```

A session paused at its spending cap rejects `user.message` with a 400, as it does any event that would start new work. The error names the events still accepted, known as settle events: `user.tool_confirmation`, `user.tool_result`, `user.custom_tool_result` and `user.interrupt`. More messages will not change the result. The bot should hold the players' lines until the session's budget has been set above the consumed list cost or removed.